The head of finance at a mid-sized manufacturer hears colleagues suggest handing the books and the monthly pay run to an AI. Her first question is what limits would need to be in place before an AI could run work like that from start to finish.

That subject is on the agenda of freee's Code with Claude session. Ryu Yokoji, freee's Co-Founder and CAIO, walks through the guardrails that let AI fully run core operations, and the session page names accounting and payroll as examples of those operations. The topic sits within freee's stated aim of having back-office work finish itself so that only the outcome reaches the customer. In the same session, Yokoji also covers the shift of freee's customers becoming builders.